**Q: I was about to put MCP tunnels into our architecture plan. They're a regular supported feature with an uptime guarantee, right?**

No. MCP tunnels on Claude Platform, which connect a workspace to private Model Context Protocol servers, are a research preview on the Claude API. Anthropic provides them "as-is" and commits to no uptime, no support and no continuity. The underlying transport comes from a third-party network provider, Cloudflare, which gives no availability commitment for it either. Anthropic can also change the feature or discontinue it at any time. Access has to be requested: fill in the form at https://claude.com/form/mcp-tunnels. Factor those terms into the plan before a workload depends on a tunnel.